**The AI security server in Inference hooks**

The AI security server is the piece of an Inference hooks integration that a developer writes. Its job is to accept verdict requests from Anthropic and answer each with allow or deny. The formats are not up to the developer: Inference hooks define a request schema for what arrives and a verdict schema for what goes back, and the server must conform to both. It is exposed at an `https://` URL on port 443, on a publicly routable host that is reachable without redirects. Only Claude Enterprise organizations can use Inference hooks.